Hoping to fetch a busy day in one request, a platform engineer at an airline's software division plans to ask for 5,000 rows of Claude Code activity at once. The Claude Code Analytics API, an Admin API endpoint that reports daily Claude Code usage, caps page size below that. Its `limit` parameter is an optional integer for the number of records on each page. The largest allowed value is 1000, and leaving it out gives 20.

```bash
curl "https://api.anthropic.com/v1/organizations/usage_report/claude_code?starting_at=2025-09-08&limit=1000" \
  -H "anthropic-version: 2026-10-21" \
  -H "x-api-key: $ANTHROPIC_ADMIN_KEY"
```

With `limit=1000`, a day of 5,000 records takes five pages, fetched by following the `next_page` cursor while `has_more` is `true`. The limit counts records, not people, and one user or API key can have several records for a day.